**Pyvar Liquidity Risk bundles a separate skill for each of its 40 functions, correct?**

No, the Pyvar Liquidity Risk plugin in the Claude marketplace includes a single skill, named `pyvar-liquidity-risk`. The number 40 counts functions. That one skill runs all of pyvar's 40 liquidity-risk functions, and it runs them on the live pyvar.com API. On the plugin's marketplace page, `pyvar-liquidity-risk` is the only item shown under "What's included", where it is labelled as a skill.